**`Sandbox unavailable: /usr/bin/bwrap is too old`**

A message like this from `claude-science serve` on Linux means that the bubblewrap binary it names is older than 0.8.0, the minimum for the sandbox in the Claude Science desktop app (now closed). Check the version using the path from the message, for example:

```bash
/usr/bin/bwrap --version
```

Then upgrade bubblewrap. Ubuntu 24.04's repositories carry a new enough version, while Ubuntu 22.04's don't. If upgrading isn't possible, approve a newer copy of your own.